An IT administrator at a publishing house is building a spreadsheet of the AI tools that staff mention. Four Anthropic names have come up: Claude Free, Claude for Work, Claude Pro and the Claude API. She wants a column that sorts them into groups, and she is unsure where Claude Pro belongs.

Anthropic's own examples settle it. Claude for Work and the Claude API are commercial products. Claude Free and Claude Pro are consumer products. These four are examples of each group, not a full list.

The grouping tells her which guidance to read. For the commercial products, the Data Processing Addendum (DPA) is automatically incorporated into the Commercial Terms of Service, while consumer products have separate guidance. Where staff reach Claude through a third-party platform, that platform's terms of service govern the use.